An engineer at a game studio wants to run the agents that triage player bug reports on a server that her own team operates, with its own database and backups. She looks for a way to sign up and isn't sure whom to ask.

The product she wants is self-hosted Claude Managed Agents, and access to it is granted on request. The request goes to the studio's Anthropic account team.

She may not need a new request, though. If she belongs to a Claude Console organization that already has access to self-hosted Claude Managed Agents, she signs in to the Claude Console at https://platform.claude.com and switches to that organization. So the path depends on her membership: switch organizations in the Console when one of hers already has access, and contact the Anthropic account team otherwise.